Automated sync in Argo CD has to be turned off before stopping an old install of a replaced beta MCP tunnel in Claude Enterprise. Then run the Helm shutdown commands without `helm uninstall` and the `&&` that precedes it, using the old install's own name (`mcp-tunnel` by default). Installs made with `kubectl apply` use the same shortened commands.

```bash
kubectl -n mcp-tunnel scale deployment/mcp-tunnel --replicas=0
kubectl -n mcp-tunnel wait --for=delete pod --timeout=330s \
  -l app.kubernetes.io/instance=mcp-tunnel,app.kubernetes.io/component=gateway
```

When the pods are gone, Argo CD users delete that install's Application, and `kubectl apply` users delete the resources in that install's manifests from the cluster.